**How MCP extensions are told apart**

A string such as `io.modelcontextprotocol/oauth-client-credentials` uniquely names one optional extension to the Model Context Protocol (MCP). The part before the slash, `io.modelcontextprotocol`, is the vendor prefix, and it can't be omitted. The part after the slash, `oauth-client-credentials`, is the extension name. Strings in this `{vendor-prefix}/{extension-name}` format follow the rules that govern MCP `_meta` keys, and MCP calls them extension identifiers.